The value `bedrock-2023-05-31` has to be sent as the `anthropic-version` header when Anthropic's Rust SDK calls a Claude model numbered 4.6 or lower on Bedrock's `bedrock-runtime` endpoint, and using a bearer token does not change that. The header is set with `.default_header(...)`, and the token is supplied through `bedrock::Auth::ApiKey`:

```rust
use anthropic::{
    platforms::bedrock,
    types::messages::{MessageCreateParams, MessageParam},
};

#[tokio::main]
async fn main() -> anthropic::Result<()> {
    let client = bedrock::ClientBuilder::from_env()
        .auth(bedrock::Auth::ApiKey("your-bearer-token".into()))
        .region("us-west-2")
        .default_header("anthropic-version", "bedrock-2023-05-31")
        .build()?;

    let params = MessageCreateParams::builder()
        .model("us.anthropic.claude-opus-4-6-v1")
        .max_tokens(1024)
        .messages([MessageParam::user("Define a mutex.")])
        .build();
    let message = client.messages().create(params).await?;
    println!("{}", message.text());
    Ok(())
}
```